**Q: We definitely haven't hit zero on our balance, yet Claude's comment says it "is too low to start another review". Shouldn't reviews keep going until the money is fully gone?**

No. Code Review can skip a review while some money remains. The phrase "is too low to start another review" in a "⚠️ Code review skipped" comment means that what's left of the budget or balance is smaller than the expected cost of one review. A balance above zero can still fall short of that amount.

The remedy is to ask an Owner to raise the limit or add usage credits. When that's in place, a commenter with write access can post `@claude review` on the pull request to get the skipped review.